Wen operates two Model Context Protocol (MCP) servers for a publisher. A public catalog search should accept any client, while an editorial tool should accept only a few chosen ones. He has been sketching two separate registration paths and dislikes maintaining both.

OAuth Client ID Metadata Documents cover both with one path. Each client identifies itself by an HTTPS URL that serves its JSON metadata, and the server decides its own trust criteria without requiring client changes. According to SEP-991, the MCP proposal created 2025-07-07, this is a unified mechanism for open servers and for servers that restrict which clients may connect. The alternatives require clients and servers to implement different mechanisms for the open and protected cases.

Wen advertises `client_id_metadata_document_supported: true` in the OAuth metadata for both servers, and only the access policy differs between them.